"The client picked the wrong model" is the title of the bug that Hana is about to file. Her recipe-scaling server asked for a particular model and rated capability as most important, yet the reply came from a different one.

Under the Model Context Protocol (MCP), that outcome is allowed. The `ModelPreferences` object that a server attaches to a `sampling/createMessage` request is always advisory. The client MAY ignore it altogether. When the client does use the preferences, it decides how to interpret them and how to balance them against other considerations. Hana's server therefore cannot count on receiving the model it asked for. It can read the `model` field of the returned `CreateMessageResult` to learn which model generated the message.

Both types are deprecated as of protocol version 2026-07-28 (SEP-2577) and remain in the specification for at least twelve months.